`TextBlock`, `ToolUseBlock` and `ContentBlock` share one namespace in the Anthropic C# SDK for the Claude API: `Anthropic.Models.Messages`, home of the non-beta request and response types. The same namespace contains `MessageCreateParams`, `Model`, `UserMessageParam`, `AssistantMessageParam`, `ToolResultBlockParam`, `Speed` and the `Tool*` classes that define tools. `MessageCreateParams` and `Speed` also exist in the beta namespace `Anthropic.Models.Beta.Messages`; the versions listed here are the ones for `client.Messages.*`.

```csharp
using Anthropic.Models.Messages;
```